Lower latency and lower spend on Claude Haiku 5.5 might seem to call for removing thinking altogether. That is possible by sending `thinking: {"type": "disabled"}`, with the condition that effort is `high` or below. A better route leaves adaptive thinking on, so the model still judges when thinking is worthwhile, and adjusts the trade between quality, speed, and cost through an optional Claude API setting. That setting is the `effort` parameter.